Every request from a ferry operator's timetable assistant already gets printed to a log. At startup the service sends Claude one greeting as a warm-up, and the team wants a duration for that request alone, without losing its log lines.

In the Anthropic Python SDK, both jobs are middleware: functions that wrap each request and its response. Register the logging function on the client, then add the timing function for the greeting only:

```python
client = Anthropic(middleware=[logging_middleware])

message = client.with_middleware(timing_middleware).messages.create(
    model="claude-opus-5-6",
    max_tokens=1024,
    messages=[{"role": "user", "content": "Hello, Claude"}],
)
```

The greeting passes through both `logging_middleware` and `timing_middleware`, which are functions that the team writes. Any other request made on `client` is logged and not timed. `with_middleware()` hands back a copy that shares the client's HTTP client, so leave that copy open.